Removing a single phone number from a Zoom Phone shared line group and removing all of its numbers both use one granular OAuth scope, `phone:delete:shared_line_group_number:admin` or `phone:delete:shared_line_group_number:master`. Assigning numbers to the group uses `phone:write:shared_line_group_number:admin` or `phone:write:shared_line_group_number:master`. These entries appear in the Shared Line Group table of `granular-scopes.md`, a reference file of the Zoom plugin in the GitHub repository anthropics/knowledge-work-plugins.